**Starting fresh while keeping saved notes (Python)**

A developer who wants a clean conversation history but still wants Claude to reach its earlier notes changes one input and keeps another. The message history is replaced with a single new user message, while the handler for the memory tool, which serves files under `/memories`, is supplied once more. The May 22, 2025 Claude Cookbook memory tutorial for Claude Sonnet 4.6 did this in Python, with a 2048-token `max_tokens` and a five-turn limit, by calling its `run_conversation_loop` function with `memory_handler=memory`.

```python
with open("memory_demo/sample_code/api_client_v1.py", "r") as f:
    code_to_review = f.read()

messages = [
    {"role": "user", "content": f"Review this API client code:\n\n```python\n{code_to_review}\n```"}
]

response = run_conversation_loop(client=client, model=MODEL, messages=messages,
                                 memory_handler=memory, system="You are a code reviewer.",
                                 max_tokens=2048, max_turns=5, verbose=True)
```